# The Amazon Bedrock upstream in the Claude apps gateway

An upstream is an entry in the `upstreams` list of `gateway.yaml` that tells the Claude apps gateway where to send inference. For Amazon Bedrock, the entry consists of `provider: bedrock`, a region, and AWS credentials.

```yaml
upstreams:
  - provider: bedrock
    region: us-east-1
    auth: {}
```

## Credentials

The empty `auth` block is the preferred form. It hands credential lookup to the AWS SDK's default credential chain, which covers environment variables, `~/.aws/credentials`, an ECS task role, EC2 instance metadata, and IRSA on EKS. The environment variables are `AWS_ACCESS_KEY_ID`, `AWS_SECRET_ACCESS_KEY`, and `AWS_SESSION_TOKEN`.

Two alternatives exist. The first is explicit credentials, written with `${VAR}` expansion, which resolves an environment variable at boot:

```yaml
    auth:
      aws_access_key_id: ${AWS_AKID}
      aws_secret_access_key: ${AWS_SK}
      aws_session_token: ${AWS_ST}
```

The second is a Bedrock API bearer token, set as `aws_bearer_token: ${AWS_BEARER_TOKEN}` inside `auth:`. In production, the gateway pod should get an IAM role rather than static keys embedded in its container image.

## Region and endpoint

`region:` selects the API endpoint region, while cross-region inference profiles route across a geo: US, EU, or APAC. A deployment in a non-US region or an AWS GovCloud (US) region, or one that uses provisioned-throughput ARNs, also needs a `models:` block with the right per-upstream IDs.

FIPS and VPC-endpoint deployments override the bedrock-runtime endpoint through `base_url`, for example `base_url: https://bedrock-runtime-fips.us-east-1.amazonaws.com`.